`/employment-legal:investigation-open` is the command that runs the `investigation-open` skill in the Employment Counsel plugin of Anthropic's claude-for-legal repository. Its argument hint is "[brief description of the allegation]", so a short account of the allegation can follow the command:

```
/employment-legal:investigation-open
Harassment complaint filed against a manager in the Austin office.
```

The description is optional. If the command is entered on its own, the skill asks for details.